Lecture slides, study guides, in-class exercises, and assessments can all be created together with AI, using an educator's established teaching context (values, constraints, and the profile of the students) as the foundation for the work. Faculty and instructional designers who want to learn this way of building materials will find it among the outcomes of the Claude Academy course "AI Fluency for educators".